**Enterprise skills in Claude Desktop's Code tab**

Enterprise skills are skills installed once on a machine for all of its users. They are the way to give every user the same skills in local and SSH sessions of Claude Desktop's Code tab. Install them on the machine where the session runs. For local sessions, that machine is each user's computer. For SSH sessions, it is each remote host.